# Rollout note: adding the ChEMBL connector for a research organization on Claude Team or Enterprise

An organization owner on a Claude Team or Enterprise plan can add the ChEMBL connector, which gives Claude access to EMBL-EBI's curated database of bioactive molecules. The owner opens Admin settings > Connectors, clicks "Browse connectors", clicks "ChEMBL", and then clicks "Add to your team".

The connector is intended for several roles:

- **Medicinal chemists** analyze structure-activity relationships (SAR), optimize lead compounds, and identify structural analogs.
- **Pharmacologists** research mechanisms of action, polypharmacology risks, and off-target effects.
- **Computational biologists and cheminformaticians** build machine learning models, train QSAR models, and run virtual screening campaigns.
- **Drug discovery scientists** identify validated targets and chemical starting points for hit-to-lead optimization.
- **Academic researchers** investigate drug repurposing opportunities.
- **Pharmaceutical project teams** conduct competitive intelligence, assess target tractability, and evaluate ADMET liabilities early in development.

Sample prompts help colleagues get started. For target-based drug discovery, which means finding validated compounds for a therapeutic target:

```
What compounds have been tested against the BCL2 protein? Show me the most potent ones with their bioactivity data
```

```
Search for GPCR agonists targeting the adenosine A2A receptor and show their mechanism of action
```

For competitive intelligence and drug repurposing:

```
Find the mechanism of action for pembrolizumab and identify all other compounds targeting the same protein
```

```
Search for approved oncology drugs that also show bioactivity against inflammatory disease targets
```